Mira is Fiverr's AI headhunter, reachable through Fiverr's MCP, an integration in the Claude marketplace for finding and hiring freelancers. Fiverr's listing points to her for more complex or ambiguous projects: the user hands Mira a brief, and she matches the user with suitable freelancers or teams. Submitting a brief through Mira may require signing in to a Fiverr account.